Lena has clicked the connect button for her team's gateway only once this morning, yet Claude Tag tells her "Too many checks in a short time." and names a wait. She later learns that two colleagues were retrying their own gateways at the same moment.

That explains it. In Claude Tag's **Federated agent access**, the message means the organization ran the gateway connection check too many times in quick succession, and the limit counts every admin in the organization, not each person separately. Entering an address that is already registered runs the check again and counts too, unless the **Skip the check** option is selected. Lena's fix is to wait the time the message names. For a gateway that is already registered, clicking **Add to bundle** in the **Gateways** table avoids entering its address again.